**`instructions`: 8,192 characters, counted after trimming**

`instructions` (`Instructions` in the C# and Go SDKs) stores standing guidance that Claude reads in every session. In the Claude Tag API, a beta open to Claude Enterprise organizations only, the text may run to 8,192 characters, measured once leading and trailing white space has been trimmed.

```json
{"settings": {"instructions": "Keep answers under five bullet points."}}
```

claude.ai labels the setting **Channel instructions**. A Bundle's instructions, labeled **Instructions**, are separate from the six Claude Tag settings.